When a GitHub repository has been renamed and a request adds it to a Claude Tag Bundle under its former name, the Claude API answers with HTTP 400 and the code `repository_renamed`, provided the repository is available to the organization. A new entry that matches nothing the organization has available gets HTTP 400 with `repository_not_available`. Both codes come from the beta Update Bundle Repositories endpoint, whose availability requirement applies to entries a list does not yet hold.